A developer builds a research assistant for a venture fund on the Claude API. Analysts want a "deep dive" toggle: for a stretch of the conversation, every serious question should get the full treatment, and afterward the assistant should go back to ordinary answers. Today they type "please be thorough and split this up" on each message.

An orchestration mode fits this need. It is a switch that applies to the whole session. With the switch on, the model aims for maximum thoroughness on each substantive request: it first scouts the task itself, then by default hands pieces of the work to subagents, which are separate model conversations running in parallel. With the switch off, the orchestration tool stays the same but returns to per-request opt-in. The toggle is delivered through mid-conversation system messages, so the model and platform must support them.